**We cached organization, role and group IDs once at setup, assuming they're permanent. Now some Compliance API calls 404. Bad assumption?**

Yes. Roles and groups can be deleted, and organizations can be unlinked from the parent tree. When a path ID does not exist or no longer belongs to a tree your key can read, you get a 404 `not_found_error`. For `org_uuid`, the message names the organization:

```text
The "ce86b5f3-7c16-48b3-a9f3-e1d2c4b8a0f1" organization does not exist or the requester is not authorized to access it.
```

For `role_id` and `group_id`, the messages are generic: `Role not found.` and `Group not found.`

Verify each failing ID against the corresponding list endpoint. Then reconcile your cache against recent organization, role or group activities in the Activity Feed.